**Three kinds of tool call, three approval paths?**

*My Claude Managed Agents (beta) agent mixes custom, built-in and MCP tools. I'm guessing each needs its own confirmation code in Python.*

One path covers them. Anthropic's reference loop (Python 3.11+, `anthropic` 2.19.0+) answers any call whose state is `ask`, meaning it awaits approval, with the same event, whether the call arrived as `agent.custom_tool_use`, `agent.tool_use` or `agent.mcp_tool_use`:

```python
{"type": "user.tool_confirmation",
 "tool_use_id": call.id,
 "result": "allow" if approved else "deny"}
```

The field stays `tool_use_id` even for custom and MCP calls. Execution is where the types differ: the loop runs only `agent.custom_tool_use` calls itself, and only once their state is `allow`. When nobody is watching the run, answer `deny`, and never answer `allow` to every paused call.